**`LoadJWTFromConfig`**

`LoadJWTFromConfig` is an example function in the Zoom plugin's Windows Meeting SDK authentication guide. It opens `config.json`, parses it into a `Json::Value` from `json/json.h`, and copies the `sdk_jwt` value into a wide string. It prints an error and returns false when the file is missing, when parsing fails, or when `sdk_jwt` is absent. The accompanying sample file also has `meeting_number` and `passcode` keys, and all three keys hold placeholder values.

```cpp
#include <json/json.h>
#include <fstream>

bool LoadJWTFromConfig(std::wstring& jwt_token) {
    std::ifstream f("config.json");
    if (!f.is_open()) {
        std::cerr << "ERROR: config.json not found" << std::endl;
        return false;
    }
    
    Json::Value config;
    try {
        f >> config;
    } catch (const std::exception& e) {
        std::cerr << "ERROR: Failed to parse config.json: " << e.what() << std::endl;
        return false;
    }
    
    if (config["sdk_jwt"].empty()) {
        std::cerr << "ERROR: sdk_jwt not found in config.json" << std::endl;
        return false;
    }
    
    std::string jwt_str = config["sdk_jwt"].asString();
    jwt_token = std::wstring(jwt_str.begin(), jwt_str.end());
    
    return true;
}
```